`timeout` is measured in milliseconds in the Anthropic TypeScript SDK and caps each attempt of a request. The default is 10 minutes. Set it on the client for all requests, or override it in a call's second argument. One consequence to know: setting `timeout` also disables the SDK's check for long non-streaming requests.

```typescript
const client = new Anthropic({
  timeout: 60 * 1000 // 1 minute for each attempt
});

await client.messages.create(
  {
    max_tokens: 1024,
    messages: [{ role: "user", content: "Hello, Claude" }],
    model: "claude-opus-5-6"
  },
  { timeout: 120 * 1000 }
);
```